**Q: I assumed turning on Claude's preserved-thinking enforcement for a test was all-or-nothing for our app. Can a single request ask for it?**

Yes, the opt-in is per request. Preserved thinking ties each thinking block to the `system` prompt, `tools` and messages that came before it. To have the Claude API enforce that match on one call, send the beta header `anthropic-beta: thinking-binding-controls-2026-08-01` and explicitly set `prefix_mismatch_behavior` inside `thinking.block_binding`:

```json
"thinking": {"type": "adaptive", "block_binding": {"prefix_mismatch_behavior": "error"}}
```

Two values exist. With `"error"` a mismatch fails the request, and with `"drop_block"` the reasoning after the edit point is lost instead. Sending the header and the explicit field together switches enforcement on for that request and puts the report in the response.